The MCP connector in Claude Managed Agents splits its setup across two places. MCP servers are declared on the agent. The credentials come in separately: they are injected from a vault at the session. A vault is the piece of Claude Managed Agents that holds credentials, so the MCP connector draws on three of the product's core pieces, namely the agent, the session and the vault.